To get a note into `CHANGELOG.md`, a contributor doesn't edit that file. They add a new file of any name to `.changelog/`, and release automation moves it over. The file opens with a Conventional Commits subject, for example:

```
fix(client): close the socket on timeout
```

Anything more, such as migration notes, comes after a blank line as Markdown. Footers there are ignored, which leaves `!` as the only breaking marker. CI fails a PR that has neither an entry nor the `skip-changelog` label. The anthropic-sdk-rust `CLAUDE.md` applies this process if `.version-manifest.json` exists.